An associate named Priya must compare how three states treat a contract question, and the partner wants a citation behind every point. Her firm already pays Thomson Reuters for its legal assistant product.

The fit is `cocounsel-legal`, a partner-built plugin from Thomson Reuters in Anthropic's Claude for Legal repository. It adds Westlaw Deep Research, which returns fully cited reports on caselaw, statutes, regulations, Practical Law and secondary sources. One run covers up to three U.S. jurisdictions, so her three states fit within the limit, and a fourth would not fit in the same run.

There are conditions. The plugin requires a CoCounsel Legal subscription with the MCP connector enabled. An MCP connector is a server that wires Claude to a data system, and this one uses OAuth. Thomson Reuters builds and maintains the plugin and handles support at cocounselsupport@tr.com.